To confirm that a rename or a metadata change reached a vault credential, check the body of the Claude API's 200 reply. A sample request that sends the name `"Example credential"` and the metadata `{"environment": "production"}` gets both values back, under `display_name` and `metadata`. Alongside them, the timestamp `"2026-03-15T10:00:00Z"` appears in `created_at` and in `updated_at`, and `archived_at` holds `null`. The call producing this reply is Update a Credential, `POST /v1/vaults/{vault_id}/credentials/{credential_id}`, in beta under `anthropic-beta: managed-agents-2026-04-01`.